**Q: Is there a way to work my WhatsApp business chats from inside Claude? We use TimelinesAI.**

Yes. The Claude marketplace lists a plugin called Business API Inbox for WhatsApp, which lets you manage your TimelinesAI WhatsApp Business API inbox from Claude. The plugin is made by IniTech Software (TimelinesAI), the name shown as its maker on the marketplace listing. It is built around the inbox you have in TimelinesAI, so it needs a WhatsApp Business API number that is connected there. The listing also includes a "View source" link for the plugin's source.